While building a chat window that displays Claude's reply as it arrives, Wei appends every incoming fragment to one string. He notices that many fragments carry the same small number and wonders whether he is receiving duplicates that he should drop.

That number is the `index` field of a streamed Claude API response. A response is made up of content blocks, and a delta is an incremental change to one of them. According to the evaluation set of the Claude Cookbook guide "Retrieval augmented generation" (July 2, 2024, written for Claude 3-era models), `index` identifies which content block a delta applies to, and multiple consecutive deltas can have the same index. A repeated value therefore means that the same block is still being updated. Wei should keep those deltas and apply each one to the block that its `index` identifies.